Midway through setup, an in-house attorney said "come back later" to a question about reporting thresholds. At the end, Claude stops and asks her something instead of saving the file, and she wonders why.

The pause is required by the cold-start-interview skill of the litigation-legal plugin (GitHub repository anthropics/claude-for-legal). After the interview and before writing the practice profile, Claude summarizes what it captured and lists the gaps: skipped sections, placeholders left blank, and questions the user deferred. It names the most important gap, explains why it is worth thinking about first, and does not proceed to writing until the user answers.

She can fill the gaps then or leave them as placeholders. Later she can edit the plugin config directly or run:

```
/litigation-legal:cold-start-interview --redo
```